# Worked example: a browser and a desktop in one Python agent

Suppose an agent has to read the heading on example.com and paste it into a text editor on a desktop. The task needs two beta features of the Anthropic Python SDK: the browser toolset, which serves Claude's browser use tool, and the computer toolset, which serves the computer use tool.

The SDK ships no browser, no desktop, no ready-made driver and no URL policy, so those pieces come from you. In the code below, `MyBrowser` and `MyDesktop` are your driver classes, meaning the code that actually operates the browser and the desktop. `backend` and `display` are the objects they control, `url_policy` is your check on navigation, `confirm` is your approval callable, and `client` is your SDK client for the Claude API.

```python
with (
    MyBrowser(backend, url_policy=url_policy) as browser,
    MyDesktop(display, confirm=confirm) as desktop,
):
    runner = client.beta.messages.tool_runner(
        model="claude-opus-5-6",
        max_tokens=1024,
        tools=[browser, desktop],
        messages=[
            {
                "role": "user",
                "content": "Copy the heading on example.com into the open text editor.",
            }
        ],
        stream=True,
        run_tools_eagerly=True,
    )
    for stream in runner:
        print(stream.get_final_message())
```

Both instances go into the same `tools` list. The tool runner, the SDK helper that runs the agentic loop, reads the `toolset_name` on every call, which is either `browser` or `computer`, and dispatches the call to the instance that matches. Setting `run_tools_eagerly=True` allows a call to begin before the streamed response has finished.

Failures are contained by toolset. If a click in the editor fails, the runner skips the computer calls that follow it in that turn, while the same turn's browser calls are not skipped.

For asynchronous Python code, the SDK also offers `BetaAsyncAbstractBrowserToolset20260801` and `BetaAsyncAbstractComputerToolset20260801`.